`workspace_id`, set in a federation profile and selected with `ANTHROPIC_PROFILE`, is how the `ant` CLI gets a workspace into a Claude Workload Identity Federation token exchange. It is needed when the federation rule is enabled for all workspaces or for more than one, the only case in which `ANTHROPIC_WORKSPACE_ID` is required. Unlike the SDK, the CLI passes that value into the exchange only through a federation profile, and `--workspace-id` never reaches the exchange. The `org:admin` endpoints of the Admin API ignore the workspace binding.